**Checklist of secrets before wiring GitHub into a Java session**

Someone preparing GitHub integration for Claude Managed Agents has two credentials to account for, and each is supplied through a different Java method.

- For the GitHub MCP server, the credential lives in a vault. The session builder references that vault by ID: `.addVaultId(vault.id())`.
- For the mounted repository, the GitHub token is set on the resource builder, `BetaManagedAgentsGitHubRepositoryResourceParams.builder()`, as in `.authorizationToken("ghp_your_github_token")`.

Both end up in the `SessionCreateParams` passed to the beta call `client.beta().sessions().create(...)`.